Sometimes a developer wants to see what an agent intends to do before anything is carried out. The Claude Agent SDK supports this: the agent can draft a detailed plan, take no actions, and halt as soon as planning is finished. This behavior is called plan mode, and in Python it is switched on by passing the value `"plan"` to the `permission_mode` argument of `ClaudeAgentOptions`, as in `ClaudeAgentOptions(permission_mode="plan")`.